A backend developer named Tomás has started writing a separate parser for each built-in tool of his team's coding agent, and the copies look almost identical. He wonders whether one function could handle them all.

It can. In Managed Agents, a beta of the Claude API (`POST /v1/agents` with `anthropic-beta: managed-agents-2026-04-01`), the returned `agent_toolset_20260401` toolset lists per-tool settings in `configs`. Every entry there, whether for `write`, `glob`, `grep` or another tool, shares four fields: `type` and `name`, which both equal the tool's name, a boolean `enabled`, and a `permission_policy`. The `web_fetch` and `web_search` entries add fields of their own on top of these.

Plain Python over the parsed JSON response covers the common part:

```python
for tool in agent["tools"]:
    if tool["type"] == "agent_toolset_20260401":
        for config in tool["configs"]:
            print(config["name"], config["enabled"], config["permission_policy"])
```